**Updating `betas` on `anthropic_beta_claude_tag_bundle_target`**

The `betas` list of an `anthropic_beta_claude_tag_bundle_target` resource in the Anthropic Terraform provider holds extra values for the `anthropic-beta` header. Changing only this list updates the resource in place, unlike a change to `bundle_id` or `type`, which destroys and re-creates it. If the API stops accepting one of the listed values, correct the list and then run the following command:

```shell
terraform apply -refresh=false
```